**Order of operations after an upgrade to Claude Opus 4.8**

A developer who replaces Claude Opus 4.7 with Claude Opus 4.8 in a Claude API application often reaches for the prompt first. The better starting place is usually the effort parameter, which trades intelligence against token spend. Prompts written for Claude Opus 4.7 perform well on the newer model without changes, while effort is likely to be more important for Claude Opus 4.8 than for any Opus before it. An upgrade should therefore include active experiments with effort.

Consider a debugging assistant that runs at `medium` and has tools for reading logs and running tests. Two complaints might come in after the switch.

The first is that its diagnosis of a difficult failure is under-thought. When a hard workload under-thinks at `medium`, raising effort is the first lever. Asking for thinking directly in the prompt is the option for a developer who needs finer control.

The second is that it reasons about the bug and seldom opens the logs. Claude Opus 4.8 tends to favor reasoning over tool calls, and in most cases this yields better results, so a low count of calls is not by itself a defect. Where more tool use is wanted, the developer can raise effort, or can state explicitly in the prompt when and how the model should use its tools. For the debugging assistant, that might be a short paragraph explaining when to read the logs and when to run the tests.